**Launch review notes: adding a backup Claude model**

*Scope.* Our Claude API service resends thinking blocks to models with preserved thinking, the feature that determines which earlier blocks a model can use. We reviewed what happens when a second model takes over.

*Risk 1: the backup can't read the primary's thinking.* Rated low for availability. An unusable block is dropped for that one request, and no error results. Quality can still be affected, because Claude answers without that reasoning. We must look up the exact pair, since a more capable target doesn't guarantee that the blocks are read.

*Risk 2: the thinking type.* Rated high. If the backup doesn't accept the thinking type that we send, the request gets a 400 error.

*Risk 3: a per-model prompt.* Rated high. The draft swapped in a different `system` prompt and `tools` list for the backup. Both sit inside the prefix check, along with every earlier message, and a change to any of them makes the thinking blocks that follow fail it. Unlike risk 1, this can end in a 400 error. Decision: one prompt, one tool list and a history that only grows. The single exception is a target model that doesn't accept system messages.

*Risk 4: switches that we don't initiate.* A router, a fallback after a refusal or a server-side fallback can change the model without our code asking, and another provider's model can take a turn. The response is the same in all of them: send the whole conversation. Two items stay open. A turn containing a `fallback` block has its own rule about which blocks to leave out, and any switch can land on a model that doesn't accept system messages.